Moving forward in Claude Team plan signup, once a tax number has been supplied, depends on that number being entered correctly. A correct entry lets the person continue and complete the remaining signup steps. The value being checked at this point is the Tax or VAT ID, which goes in an optional field shown for addresses eligible for tax purposes.